**Q: A contractor is building our usage charts on Claude Platform on AWS and has no need for spend data. Can I expose one without the other?**

Yes. The Usage and Cost Analytics API has two routes on this platform, and each has its own AWS IAM action:

```text
GET /v1/organizations/analytics/usage   ListAccountUsage
GET /v1/organizations/analytics/cost    ListAccountCost
```

Write a custom policy that allows `aws-external-anthropic:ListAccountUsage` and omits `ListAccountCost`. Avoid the managed policies `AnthropicReadOnlyAccess`, `AnthropicInferenceAccess` and `AnthropicLimitedAccess` for this role, because their `List*` wildcard matches both action names. Calls to either route are recorded in AWS CloudTrail as Data events.